Oh Ju-young of Lotte Homeshopping, a Korean home shopping operator, described the company's search for a chatbot provider in Anthropic's case study. "We conducted tests and POCs with several chatbot providers and were quite disappointed," Oh Ju-young said, using POC for proof of concept. The quotation continues: "Sendbird's accuracy and flexibility, paired with Claude, solved the problems others couldn't." Sendbird is the messaging platform through which the company deployed Claude.